Sometimes a prompt can't be shortened, for example when an agent needs its whole underwriting manual on each Claude API call. Since the number of tokens processed drives latency, cutting input is the simple lever, but it isn't available in that case. The fallback is to keep those tokens on the server so that they aren't reprocessed or resent each time. Two Claude API features serve this purpose: prompt caching, for a repeated prefix, and message threads, for the conversation.